# Setup checklist: Claude Docs, Sheets and `/design-sync` in Claude Code

Teams adopting claude.ai artifact templates from Claude Code depend on a connector, a session type and, on some plans, an organization setting. Work through these checks before the first request.

**1. Confirm the Claude Docs connector.** Run `/mcp`. A connected Claude Docs appears as `claude.ai Claude Docs`. Looking for a Docs command will not help, since the feature is delivered as a claude.ai connector.

**2. Decide whether it stays on.** This connector can be disabled individually. Doing so affects more than documents, though, because the Sheets template needs the same connector. If you ask Claude for things like a shared task spreadsheet, keep it on, or turn it back on first.

**3. Use a local session for design system syncs.** `/design-sync` publishes a React design system's components as a Design System artifact on claude.ai. It works from a local Claude Code session in which artifacts are available for your plan and sign-in. Artifacts are offered on Pro, Max, Ultra, Team, and Enterprise plans. Neither a cloud session nor a `claude remote-control` session can sync to an artifact.

**4. On Team or Enterprise, check the organization setting.** Creating a first Design System artifact requires **Design systems** to be turned on under **Organization settings > Artifacts** on claude.ai. Enterprise organizations start with this setting off. Where the organization uses custom roles, you also need the **Design systems** capability. An Owner is the person to ask for the setting or the capability.

After fixing a missing `/design-sync` requirement, start a new session before running the command again.